A connection to docs.slint.dev is available through a Claude marketplace plugin, by way of a component called Slint Docs. That component is one of a pair, and its companion is named `slint`, which is intended for work on `.slint` UI code. Together, Slint Docs and `slint` are the two items that the marketplace lists as included in Slint AI Plugins.